A social media coordinator has just read Claude's critique of a batch of posts and is unsure what she can ask for now: a complete rewrite, or something smaller. The brand-review skill in the marketing plugin of Anthropic's knowledge-work-plugins repository tells Claude to end by asking "Would you like me to:" and offering four next steps. It can revise the full content with the suggestions applied. It can focus on fixing just the high-severity issues, the ones rated High. It can review additional content against the same guidelines. It can also help document the brand voice for future reviews. She might pick the second option when time is short, or the third to check next week's posts by the same standard.